Wei's interactive inventory panel behaves differently in two chat clients. In the first, its button opens a supplier's website and every server tool responds. In the second, the link never opens and one tool call is refused. He spends an afternoon searching his own code for a bug.

The panel is an MCP App, an HTML interface that a Model Context Protocol (MCP) server returns and a host renders in a sandboxed iframe. All communication between an MCP App and its host goes through the postMessage API, and the host controls which capabilities the app can access. A host might restrict which tools an app can call, or it might disable the `sendOpenLink` capability.

Both of Wei's symptoms match those host restrictions, so the second client's settings are worth ruling out before he rewrites anything. His app cannot assume that every host grants the same access.